A Slack notice about a regulatory gap can carry citations, deadlines or compliance conclusions that have not been confirmed as current. For such messages, Anthropic's claude-for-legal regulatory-legal plugin instructs Claude to tell the user, before sending, that the citations are unverified, and to offer to append a "verify before acting" line for the recipients. The trigger is any one of those three kinds of content. This instruction is the third step of the per-send confirmation procedure in the gap-surfacer skill.